**We already keep a regulatory-tracking spreadsheet. I'm guessing I'll have to retype all of it into the Regulatory Counsel plugin's interview?**

No retyping is needed. Before its watchlist questions, the `/regulatory-legal:cold-start-interview` skill in Anthropic's claude-for-legal repository asks whether you already have a watchlist, a regulatory-tracking spreadsheet or a prior gap-analysis memo. Paste the contents or share a file path, and Claude is instructed to extract the regulators and the materiality criteria (what counts as important to you) from it. If you say "no," it asks the questions one at a time: which regulators you watch, why each one, and whether there are any you are not watching that maybe you should be. A sample reason it gives is "FTC because of the consent decree."